**How long a first `-p` run waits for claude.ai skills**

On a machine that has never synced skills, a Claude Code run started with `-p` (non-interactive mode) and `CLAUDE_CODE_SYNC_SKILLS` set to `1` pauses for the list of skills enabled on your claude.ai account. That sync needs claude.ai authentication. The pause lasts at most five seconds by default, expressed as 5000 milliseconds. If the list is still incomplete at the deadline, Claude Code sends the first query anyway, using only the skills that arrived in time. To lengthen or shorten this wait, change `CLAUDE_CODE_SYNC_SKILLS_WAIT_TIMEOUT_MS`.

```bash
export CLAUDE_CODE_SYNC_SKILLS_WAIT_TIMEOUT_MS="10000"
```